Two required fields, `issuer_url` and `audiences`, connect tokens to an `auth.issuers` entry on a self-hosted Claude Managed Agents server. `issuer_url` is the OpenID Connect issuer's URL, written exactly as it appears in the tokens' `iss` claim. `audiences` holds the values that the `aud` claim can carry. Listing an application's client ID there admits tokens the application already holds. Do that only if those tokens go nowhere else, since the server accepts them from any holder.

```yaml
auth:
  issuers:
    - name: workforce
      issuer_url: https://login.example.com
      audiences: [cma-server]
      roles:
        - group: agent-builders
          role: developer
```